**Pull request comments: an error summarizer in TypeScript**

This helper turns a failed Claude Managed Agents (beta) response into one log line. It receives the HTTP status and the parsed JSON body.

```typescript
function summarize(status: number, body: any): string {
  if (body.error.message.includes("stale")) return "conflict";
  if (status >= 400 && status < 500) return "bad input";
  return body.type;
}
```

**Comment 1.** Searching `message` for "stale" is fragile, because the text of `message` can change. A conflict is identified by HTTP status 409. That status carries `conflict_error` and means the request clashes with the resource's current state, as when an agent is updated with a stale `version`.

**Comment 2.** "bad input" merges cases with different fixes. Status 400 (`invalid_request_error`) is a malformed request or one missing required parameters. Status 404 (`not_found_error`) is a resource that doesn't exist. Status 413 (`request_too_large`) is a body over the maximum allowed size.

**Comment 3.** `body.type` tells us nothing, since it is `"error"`. Managed Agents follows the standard Anthropic API error format, a body with `type`, `error` and `request_id`, and the specific kind sits in the inner `error.type`.

**Comment 4.** The helper drops `request_id`. That `req_` value lets Anthropic trace a request end-to-end and belongs in any issue we report, so the log should keep it.

Revised version:

```typescript
function summarize(status: number, body: any): string {
  const hints: Record<number, string> = {
    400: "malformed or missing required parameters",
    404: "resource does not exist",
    409: "conflicts with current resource state",
    413: "request body too large",
  };
  const hint = hints[status] ?? body.error.message;
  return `${status} ${body.error.type}: ${hint} [${body.request_id}]`;
}
```